**Tracing a Claude Code telemetry export to a developer**

To tell which developer produced a terminal telemetry export, an organization using the Claude apps gateway relies on the identity in the gateway-issued JWT. After a sign-in with `/login`, the Claude Code CLI copies that identity onto every export, while anything logged ahead of the sign-in remains without it. Anthropic never receives these values, since Claude Code's OpenTelemetry data travels solely to destinations that the organization has configured. The three attributes to query are `user.id`, `user.email` and `user.groups`.